**Hand off to Claude Code in Cowork**

Hand off to Claude Code is a Cowork option that Claude Desktop v3.1623.0 (2026-10-20) added to the menu under a design's name. It has two possible outcomes: it opens Claude Code with a prompt to build the design in the user's codebase, or it gives the user that prompt to paste.